**We set `CLAUDE_CODE_DISABLE_NONESSENTIAL_TRAFFIC` for our self-hosted sessions and now `gh` is missing. Related?**

Yes, that variable explains it. Claude Code can provide a built-in `gh`, limited to `gh api`, on self-hosted runners that use Anthropic-managed git, run v2.1.287 or later, and don't include the GitHub CLI in their image. When the session environment sets `CLAUDE_CODE_DISABLE_NONESSENTIAL_TRAFFIC`, Claude Code doesn't supply it, and the session is left with no `gh`. For Claude to use the built-in `gh` for pull requests, comments or CI results, the variable has to be absent from the session environment. Self-hosted environments are in public beta on Team and Enterprise plans.